A developer scripting agents for a recruiting tool in Python looks for a place to put `auth` on an MCP server entry and finds that the SDK offers no such field. She wonders whether she has to abandon it.

She can keep it. In self-hosted Claude Managed Agents, `auth` and `agent_token_header` make the server send an agent identity token, a signed JWT naming the agent, but the SDK has neither field. Add the field to the entry as an extra field, or send the request as plain JSON.

The Python, TypeScript, Go, Java, PHP and Ruby SDK pages show how to send extra fields, though some show them only at a request's top level. In that case make `mcp_servers` itself the extra field and send the entire list:

```json
{
  "mcp_servers": [
    {
      "type": "url",
      "name": "candidates",
      "url": "https://mcp-gateway.example.com/candidates",
      "auth": {
        "type": "agent_token",
        "audience": "https://mcp-gateway.example.com"
      }
    }
  ]
}
```